**How a custom tool call executes**

A custom tool in Claude Managed Agents (beta) is never run by Claude itself. The call happens in three steps during a session. First, the agent emits a structured request for the tool. Next, your code performs the operation. Finally, you return the result to the session, and Claude uses it to continue the task. For a tool named `get_weather`, for example, the weather lookup is done by your code and Claude only asks for it.